A size limit written as a plain numeric comparison fails in Python when the size is unknown. Inference hooks file checks (beta, Claude Enterprise only) send the AI security server `null` if Anthropic lacks the size at send time, and a number may have been reported by the caller. Type rules need similar care: the type comes from the bytes where possible, otherwise from the caller, else `application/octet-stream`. The fields are `file.size_bytes` and `file.media_type`.

```python
size = frame["file"]["size_bytes"]
size_unknown = size is None
too_big = size is not None and size > limit
```